**We're planning one recurring Claude agent job per customer. Is there a ceiling on how many we can set up?**

There is. Claude Managed Agents supports a maximum of 1,000 scheduled deployments for each organization. A scheduled deployment is the beta object, created with the Deployments API, that makes an agent start sessions on a cron schedule. Because the limit applies to the organization as a whole, a design with one deployment per customer can cover at most 1,000 customers under it, and fewer if other teams in your organization have deployments too. If you need more, contact Anthropic support.